Late on a Friday, a backend engineer has to add a page to his team's docs site on Mintlify. He rarely touches the docs and cannot remember how the building blocks of a page are written or which settings the site accepts. If he asks an AI assistant, he wonders, where would it get those details?

The Mintlify plugin in the Claude plugin marketplace addresses this with reference knowledge. According to its listing, the plugin gives Claude accurate knowledge of the Mintlify platform, supplying component syntax and configuration options from "precise reference knowledge that covers every Mintlify component, navigation pattern, and configuration setting." The three areas named there match the engineer's gaps: how a component is written, how navigation is arranged, and how the site is configured. He can describe the page he needs, and Claude draws the syntax and options from that reference.